**Claude Max subscriber, billed on the web. Received a Pro gift. Does redeeming it downgrade me?**

It doesn't put you on the gifted plan. When a Claude Max subscriber who subscribes on the web redeems a lower-tier gift subscription, such as a Pro gift, the value of the gift is converted to account credit. That credit is automatically applied to your future invoices, so you don't need to apply it yourself. A gift for the same or a higher Max tier is handled differently and extends or upgrades your Max subscription. If your Max subscription were active through the iOS App Store or Google Play Store, you would have to wait for it to end before redeeming any gift.